A researcher has been building an analysis pipeline with Claude Code in his local terminal all morning. A long stretch of the conversation is about a plotting library that he has since abandoned. He doesn't want to throw away the whole session, but the detail in that stretch no longer helps.

The rewind menu in Claude Code handles this as well as rollbacks. In a local terminal session, it opens with the `/rewind` command or with two presses of `Esc` on an empty prompt. Besides rolling code or conversation back to an earlier prompt, the menu can summarize part of the conversation when that part has gone stale. This suits his case better than `/clear`, which starts over entirely. It also addresses a cost: in a long session, old context keeps counting toward usage.